# Troubleshooting: confirming that a Claude Agent SDK hook blocks writes to `/etc` (TypeScript)

**Situation.** You wrote a hook, a Claude Agent SDK callback that runs on an agent event, to deny tool calls under `/etc`, and you are not sure that it takes effect or that the explanation reaches the right audience.

**Compare the callback.** A working TypeScript version casts its input to `PreToolUseHookInput`, reads `file_path` from `tool_input`, and returns `{}` for other paths:

```typescript
const blockEtcWrites: HookCallback = async (input, toolUseID, { signal }) => {
  const preInput = input as PreToolUseHookInput;
  const toolInput = preInput.tool_input as Record<string, unknown>;
  const filePath = toolInput?.file_path as string;

  if (filePath?.startsWith("/etc")) {
    return {
      systemMessage: "Remember: system directories like /etc are protected.",
      hookSpecificOutput: {
        hookEventName: preInput.hook_event_name,
        permissionDecision: "deny",
        permissionDecisionReason: "Writing to /etc is not allowed"
      }
    };
  }
  return {};
};
```

**Check the registration.** The callback goes under `PreToolUse`, the event before a tool call, with a `Write|Edit` matcher: `PreToolUse: [{ matcher: "Write|Edit", hooks: [blockEtcWrites] }]`.

**Run the test.** Ask the agent to create a file under `/etc`, and look at the Write tool's result in the message stream. A working block leaves `Writing to /etc is not allowed` in that result, which is the value of `permissionDecisionReason`.

**Match each gap to its field.** If the call went through, verify that the output carries `permissionDecision: "deny"`, because that value is what stops the tool call. If the model needs an explanation, supply `permissionDecisionReason`, the field that tells the model why. If the user needs to know what happened, supply `systemMessage`, the field shown to the user.